A team running a spreadsheet-analysis server built it on two assumptions: it serves one chat at a time, and a "summarize" step arrives through the same process that handled the earlier "load" step. Their lead, Viktor, wants to know whether those assumptions are safe.

The Model Context Protocol (MCP), specification 2026-07-28, advises against both. Servers SHOULD be ready for requests that belong to multiple tasks, threads or conversations. They also SHOULD NOT require the client to reuse one connection or process for related operations. Both rules follow from MCP being stateless, with each request processed independently.

For Viktor's team, this means the summarize step should work no matter which connection delivers it. The loaded spreadsheet is state that spans requests, so it needs an explicit identifier that the client sends with every request about it.